**Q: I've built test harnesses for years, and the Claude Academy eval example looks like a toy. Surely serious AI evaluation needs far more elaborate orchestration?**

The structure is simple, but it is the foundation that most AI evaluation systems are built on. The Python pipeline in the course "Claude with Amazon Bedrock" has three functions: `run_prompt` merges a test case with the prompt template and gets Claude's output, `run_test_case` grades that output, and `run_eval` loops over the dataset and collects the results.

Complexity comes in elsewhere, in the grading logic and in prompt optimization, not in the basic orchestration of running tests. The course's first version assigns a fixed score of 10 to every response, and its missing piece is graders that can evaluate whether Claude's outputs are correct.